**Raw data in the Zoom Video SDK**

Raw data is the Zoom Video SDK's term for media that is uncompressed and unprocessed. The Linux guide in the partner-built Zoom plugin (Anthropic's knowledge-work-plugins repository) names three kinds. Video comes as YUV420, also called I420, with its Y, U and V planes kept separate. Audio comes as PCM 16-bit, meaning raw audio samples. Share data uses YUV420 as well, exactly the format used for video.